# Decision guide: what `claude plugin list` is telling you

`claude plugin list` is the Claude Code shell command that shows your plugins. Four surprises in its output point to four different causes.

**The plugin loads although you turned it off.** The row says `Disabled in ~/.claude/settings.json but still loads`. Your `false` in user settings was overridden by a `true` in a source with higher precedence. Read the rest of the row, because it names that source, as in `— project settings enable it, which overrides your user setting`. The `/plugin` panel shows the same message.

**The plugin is listed although you uninstalled it.** On Windows, after a successful `claude plugin uninstall` at project or local scope, suspect duplicate install records. `installed_plugins.json` held two for the project folder under different spellings of its path, and the uninstall took out one. Check with:

```shell
claude plugin list --json
```

A leftover row whose `projectPath` is `c:\work\app` when you worked in `C:\work\app` confirms the diagnosis.

**The version reads `unknown`.** For a plugin that comes from git, `Version: unknown` can mean Claude Code failed to read the commit that serves as its version. Whether the plugin has a repository of its own or sits in a git-hosted marketplace makes no difference to this symptom.

**A hook message appears.** `Couldn't load hooks from <path>`, `Failed to load hooks from <path>`, and `Hook load failed` report that the plugin's hooks didn't load. Repair whatever the message names, such as invalid JSON or an absent top-level `hooks` key. These messages also show in the **Errors** tab of `/plugin`.